**We've left 4.x behind. What's supported beyond it?**

*Planning a model picker for an agent that reasons between tool calls on the Claude API. Skip the 4.x ones, please.*

Anthropic's tutorial on thinking across tool calls supports fourteen models outside the 4.x group. By family:

- **Fable:** `claude-fable-5-2`, `claude-fable-5-1`, `claude-fable-5`
- **Mythos:** `claude-mythos-5-2`, `claude-mythos-5-1`, `claude-mythos-5`, `claude-mythos-preview`
- **Opus:** `claude-opus-5-6`, `claude-opus-5-5`, `claude-opus-5`
- **Sonnet:** `claude-sonnet-5-6`, `claude-sonnet-5-5`, `claude-sonnet-5`
- **Haiku:** `claude-haiku-5-5`

Haiku has a single entry in this range, while Mythos has four once you count the preview model. The tutorial's sample code picks `claude-opus-5-6` from this set and runs it with adaptive thinking.